AI Fluency for Scientists (beta) is a course on Claude Academy. It is a structured program that teaches scientists how to approach their work in an AI-fluent way. The course has 40 lessons and takes about 3 hours in total. Finishing it does not earn a completion badge, and the course is labeled beta.